**Where a Zoom RTMS recording is saved and when it closes**

A recorded Zoom stream ends up in the `recordings` folder as a `.pcm` file whose name is the stream's ID, taken from `rtms_stream_id` in the webhook payload. Writing is done through a Node stream opened with `fs.createWriteStream`, and that stream stays open until the client's `onLeave` callback fires and calls `audioStream.end()`. This is how output is handled in the audio recording example, written with `@zoom/rtms`, in the RTMS skill of the partner-built Zoom plugin.

```javascript
const streamId = payload.rtms_stream_id;
const audioStream = fs.createWriteStream(`recordings/${streamId}.pcm`);

client.onLeave(() => {
  audioStream.end();
});
```